**A successful Claude response can still leave an extracted field empty or unsupported**

Asking in a prompt for every field to be filled and cited does not bind the Claude API to deliver both. With citations enabled and a request for one "field: value" line per field, a parsed result may be missing an order number entirely, or may hold a delivery date with no citation behind it. The application has to detect these gaps itself. Its parser should end with a verification step confirming that each requested field has a value plus at least one citation.